A helpdesk bot at a logistics company receives tickets that contain only an employee's email address, sometimes typed with capitals or with a plus tag such as `jane+hiring@example.com`. Its developer downloads the whole Claude Enterprise (claude.ai) member list and cleans up addresses in local code to find the right person.

That matching can be handed to the Claude Enterprise Admin API. The list endpoint `GET /v1/organizations/users` accepts an `email` filter for looking up a specific member. Case is ignored, and common variants of the same address are tolerated, so `jane+hiring@example.com` matches `jane@example.com`.

In the Python SDK, using an Enterprise Admin API key with the `read:members` scope in `ANTHROPIC_API_KEY`:

```python
client = anthropic.Anthropic()

users = client.organization.users.list(email="jane@example.com")

for user in users:
    print(f"{user.id}: {user.email} ({user.role})")
```

The bot can then use the returned `id` for requests that act on that member.